A build engineer named Kofi inherits setup scripts from three teammates. One script switches Claude Code features with `1` and `0`, another with `TRUE` and `False`, and a third with `yes` and `off`. He plans an afternoon of rewriting them into a single style, afraid that some spellings are silently ignored.

The rewrite is mostly unnecessary. Claude Code environment variables that turn a behavior on or off accept `1`, `true`, `yes`, or `on` to enable it, and `0`, `false`, `no`, or `off` to disable it. Casing doesn't matter, so `TRUE` and `False` both count.

Kofi does need to look for the exceptions. Some variables only check whether they are set at all, so any non-empty value, even `0`, turns their behavior on. `DISABLE_TELEMETRY` and `DISABLE_ERROR_REPORTING` are two of them. For those, turning the behavior off means unsetting the variable or giving it an empty value.